If a link meant to open Claude Code shows up in a GitHub README, issue or wiki as bare label text that cannot be clicked, the renderer is the cause. A Markdown link written as `[label](claude-cli://...)` loses its URL there and displays only `label`. GitHub does not allow `claude-cli://`, the custom scheme behind Claude Code deep links. Showing the full URL inside a code block lets people copy it into the browser address bar instead.